For a weekly summary email, operations analyst Hugo wants each line to show an integration's name and link, plus the name of the person listed as resolving the request. He is looking for where those details sit in the response.

They are in two nested objects of the Connector Request returned by `GET /v1/organizations/connector_requests/{directory_connector_id}`, the Get Connector Request endpoint. The example response shows them with placeholder values:

```json
{
  "directory_connector": {
    "id": "id",
    "description": "description",
    "directory_url": "directory_url",
    "name": "name",
    "type": "directory_connector",
    "url": "url"
  },
  "resolved_by": {
    "email_address": "email_address",
    "name": "name",
    "type": "user_actor",
    "user_id": "user_id"
  }
}
```

Hugo can take `directory_connector.name` and `directory_connector.directory_url` for the integration and `resolved_by.name` for the person. The `type` values are `"directory_connector"` and `"user_actor"`. The endpoint is part of the Connectors API, in beta for Claude Enterprise organizations only, and every call requires `anthropic-beta: ce-connectors-2026-09-16`.